Knowing what an API can and can't do is the purpose of the `evaluateGuide` fields, which accompany the endpoints returned by a Postman Orbit search in one Claude marketplace plugin. An integration task brief can also be generated for whichever APIs the user selects. The marketplace listing attributes both capabilities to `discover`, a component of the Orbit by Postman API and MCP Server plugin.